**How MCP clients and servers agreed on version and capabilities before SEP-2575**

Agreeing on a protocol version, learning the server's capabilities and `serverInfo`, and sharing the client's capabilities and `clientInfo` all used to happen in one step of the Model Context Protocol (MCP). No resources could move between client and server until that step had finished. The step was the mandatory 3-way initialization handshake, as recorded in SEP-2575 ("Make MCP Stateless", created 2025-06-18), the proposal to remove it. Because that Final SEP documents a design at the moment it was accepted, anyone building on MCP today should consult the current specification and its changelog.